A dictionary type, like its map and record counterparts, lists no keys when it appears in a schema for Claude API structured outputs. That leaves Claude with no keys to fill for the object. The rule is to name every key explicitly, as this TypeScript SDK schema does with Zod:

```typescript
const AddressSchema = z.object({
  street: z.string(),
  city: z.string(),
  country: z.string()
});
```

Objects with arbitrary keys, where the names aren't known in advance, are a separate case with their own schema rules.